**Q: Do all the AWS options get configured the same way in the Claude Desktop Enterprise Admin Console? We're comparing Bedrock, Bedrock Mantle, and Claude Platform on AWS.**

Two of them match and one differs. For Amazon Bedrock with IAM Identity Center and for Claude Platform on AWS, the recommended **Credential kind** on the **Connection** page is **Interactive sign-in** through IAM Identity Center, with four fields:

- **AWS SSO start URL**
- **AWS SSO region**
- **AWS SSO account ID**
- **AWS SSO role name**

For Bedrock Mantle, the recommended credential kind is **Helper script**. Enter the path of a script that prints the bearer token. The console stores only that path, so you install the script on every device, in a folder that only administrators can change.